**Claude Code v2.1.280 and missing safety verdicts**

v2.1.280 is the dividing line for how Claude Code's auto mode handles a response with no safety verdict from the server. Before v2.1.280, Claude Code denied each action from such a response immediately and never stopped the turn. From that version on, Claude Code waits before some of these denials, and after repeated responses with no verdict auto mode can stop the turn with `Auto mode is unavailable — the server returned no safety verdict...`.